**How to enable compaction and read the result with the Anthropic C# SDK (beta)**

Compaction is a beta context-management feature of the Claude API, so C# code requests it through `client.Beta.Messages` with types from `Anthropic.Models.Beta.Messages`.

1. Build the beta `MessageCreateParams`, list `"compact-2026-01-12"` in `Betas`, and put a `BetaCompact20260112Edit` in the `Edits` of a `BetaContextManagementConfig`.
2. Send the request with `client.Beta.Messages.Create`, which returns a `BetaMessage`.
3. Look through `resp.Content` for a compaction block. That property is an `IReadOnlyList<BetaContentBlock>`. Each element is a discriminated union, meaning that it holds exactly one of 18 block variants, and a `TryPick*` method narrows it to the variant you want.

```csharp
using Anthropic;
using Anthropic.Models.Beta.Messages;

AnthropicClient client = new();

var betaParams = new MessageCreateParams
{
    Model = "claude-opus-5-6",
    MaxTokens = 16000,
    Betas = ["compact-2026-01-12"],
    ContextManagement = new BetaContextManagementConfig
    {
        Edits = [new BetaCompact20260112Edit()],
    },
    Messages = messages,   // the conversation so far
};
BetaMessage resp = await client.Beta.Messages.Create(betaParams);

foreach (BetaContentBlock block in resp.Content)
{
    if (block.TryPickCompaction(out BetaCompactionBlock? compaction))
        Console.WriteLine($"compacted: {compaction.Content is not null}");
}

if (resp.ContextManagement is { } ctx)
{
    foreach (var edit in ctx.AppliedEdits)
        Console.WriteLine($"cleared {edit.ClearedInputTokens} tokens");
}
```

The first loop prints a boolean for two reasons. A failed compaction leaves `BetaCompactionBlock.Content` null, so the null check reports success or failure. The content can also hold secrets, so it should stay out of both logs and displayed output.

Token counts come from a different place. Metadata about context edits is not among the content blocks: it lives on `BetaMessage.ContextManagement`, a separate nullable field. After the pattern match confirms that the field is present, each entry in `AppliedEdits` reports how many tokens were cleared through `ClearedInputTokens`.